**We run a model router in front of the Claude API. Capture before it or after it when debugging dropped thinking blocks?**

After it. Take the capture as requests leave the router, and do the same for any gateway or proxy on the path. On models with preserved thinking (Claude Opus 5.5+ and Claude Haiku 5.5, among others), the API checks replayed `thinking` blocks against the `system` prompt, `tools` and earlier messages it actually receives. A router can rewrite any of those three after your application code has finished building the request. A log taken inside your app shows only what you handed to the router, so an edit introduced there would be absent from the capture even though the API sees it.